Staff at a property management company have Claude build small interactive pages that are saved on their computers. Olga, the administrator, is happy with the pages but doesn't want them pulling data through employees' connected tools.

These pages are live artifacts, and Claude Desktop on third-party (3P) offers three keys that limit them:

* `liveArtifactsEnabled` set to `false` turns live artifacts off.
* `artifactsClaudeEnabled` set to `false` stops them from asking Claude.
* `artifactsConnectorsEnabled` set to `false` stops them from calling users' connectors.

The second and third keys require Claude Desktop 19.9903.0 or later. Olga needs the third:

```json
{
  "artifactsConnectorsEnabled": false
}
```

It has a side effect. In Claude Desktop 20.10192.0 or later, this setting also stops users from sending designs to other apps.